**The five non-list tools of the Demographic and Health Surveys MCP**

The Demographic and Health Surveys (DHS) MCP is a Model Context Protocol integration on the Claude marketplace that connects AI tools to the DHS Program's public aggregate-indicator API. Besides its nine tools whose names start with `list_dhs_`, it provides five more:

```
search_dhs_indicators_by_text
get_dhs_indicator_profile
resolve_dhs_filters
search_dhs_indicator_data
get_dhs_data_availability
```

Two of these names begin with `search_`, two with `get_`, and one with `resolve_`. Together with the list tools, they bring the MCP's total to 14.